A systems administrator at a software firm is asked on Monday morning how the mobile team used Claude over the past three weeks. The engineering director would like an answer the same day.

A smart report fits the request. Smart reports are a beta feature for Claude Enterprise plans, announced by Anthropic on September 10, 2026, that show the work done with Claude, its cost, and friction in sessions. To run one, an admin makes four choices: a team, a time range of up to 28 days, the products to include (chat, Claude Code, or Cowork), and any questions to answer. The report arrives in a few hours.

Provided an Owner has turned the feature on, the administrator picks the mobile team, sets a 21-day range, which is within the 28-day limit, selects Claude Code, and adds the director's questions.